**How to build a scope slide with included and excluded segments**

These steps apply the rules of the pitch-deck skill, which belongs to the Pitch Agent plugin in Anthropic's financial-services repository and guides Claude in populating investment banking PowerPoint templates.

1. **Sort the template's shapes.** An instruction box has a bright color such as yellow or orange and light guidance text like "Insert X here". Delete it entirely and build new content with production formatting. A layout placeholder comes from the slide master or layout, has neutral theme colors and says "Click to add text". Keep that shape and change only the text. When in doubt, look at an empty slide from the same template, where layout placeholders persist. Instruction boxes are regular shapes.

2. **Choose the symbols.** Items within scope get ✓ and items outside scope get ×. Use • for commentary or a neutral list, 1. 2. 3. for rankings or process steps, and – for sub-bullets.

3. **Limit the text.** A content box holds at most 6-7 bullets, each no longer than 2 lines. Put parenthetical examples on the same line or indented below, and leave no orphan word, meaning a single word alone on a new line.

4. **Match font sizes by level.** "Segments Included" and "Segments Excluded" must be the same size, as must "Definition" and "Scope Rationale". Left and right column bullets match, every block label matches the others, and so does every section header. Bullets in a section share symbol, size and indent.

5. **Align the boxes.** Boxes stacked vertically need identical left margin position, bullet indentation, text start position and box width. Boxes side by side need identical top position, internal padding and, where possible, height.